Kwame maintains an onboarding helper for a ski-boot manufacturer's new hires. Its tone is set in a prompt string, while terminology rules live in nested Markdown instruction files across several folders. He wants the hosted version to follow all of them and is unsure where the files belong.

Those files are the Claude Agent SDK's `CLAUDE.md` hierarchy, which works alongside `system_prompt` (`systemPrompt` in TypeScript). In Claude Managed Agents (beta), both map to a single `system` string on the agent, so Kwame merges the text himself. The field is `System` in C# and Go and `system_` in Ruby. A Python weather agent shows the placement:

```python
agent = client.beta.agents.create(
    name="weather-agent",
    model="claude-opus-5-6",
    system="You are a concise weather assistant.",
    tools=[{"type": "agent_toolset_20260401"}],
)
```

Later edits that change the agent produce new server-side versions. Parts of this migration don't apply as written on Amazon Bedrock.